A session that finished its work last week still has its transcript today unless someone has deleted it, since a Claude Managed Agents session is a stateful resource. Deletion by the developer is what ends a transcript's persistence. The Managed Agents session event stream, a beta feature, is not eligible for Zero Data Retention (ZDR). Self-hosted Managed Agents under Legacy ZDR is the only exception to that ineligibility.